An effort level names how many tokens Claude should spend (`output_config.effort` in the Messages API), but the same name does not mean the same thing on Claude Sonnet 5.5 and Claude Sonnet 5. Claude Sonnet 5.5's levels are calibrated differently, so a given level produces a different amount of thinking than it did on the earlier model. When migrating, run a fresh effort sweep, meaning a test of several levels on your evals, and do not carry over the setting used on Claude Sonnet 5.